The Claude in Amazon Bedrock user guide is the place to find documentation on using Claude through Amazon Bedrock. Anthropic's Claude Help Center answers the question "Where do I find Claude in Amazon Bedrock documentation?" by sending readers to this guide, in an article dated March 16, 2026. That article belongs to the Help Center's Amazon Bedrock collection and contains no instructions of its own beyond the pointer to the user guide.